A Cowork project and a claude.ai project are separate things, stored apart and with different capabilities. The Cowork project lives only on your computer, can hold local folders, and can't be shared with teammates. The claude.ai project lives in your Claude account, holds no local folders, and can be shared with teammates on Team and Enterprise plans.